Whether an answer is owed is what separates Model Context Protocol (MCP) messages from one another. If the receiver must respond with a result, the message is a request. If it travels one way with nothing required in return, it is a notification. Direction does not decide this: client and server both send notifications, and either can start an exchange at any moment.